While wiring up a smart-home controller, a developer switches off Claude's reasoning so that "dim the kitchen lights" triggers a tool call sooner. She then wonders whether to delete the effort level from her configuration, assuming it now controls nothing.

It still matters. With thinking off on the Messages API, Claude does no reasoning first: it starts its answer or its first tool call right away, and the response has no reasoning blocks. Effort continues to apply to the text and tool calls that Claude produces, so her chosen level remains in play.

On Claude Haiku 5.5 the setting is `thinking={"type": "disabled"}` in the Python SDK. On Claude Sonnet 5.5 it is `"between_tools"`, where progress updates still arrive as thinking blocks. Both need `high` effort or lower. She should test the tool path, because with no thinking Claude can skip a needed tool call or write one as plain text.